**A planning conversation about a recipe scaler built on Claude**

Priya manages a meal-kit app whose new feature calls the Claude API to adjust recipes. Tomas is the engineer. They want the feature to count as a non-promptable offering, a Claude Platform classification that rests on limits the product enforces.

**Priya:** Our system prompt tells Claude to handle only recipes. Does that settle the classification?

**Tomas:** No. The prompt is useful and we should keep it, but a prompt alone isn't enough. The app itself has to enforce the limits.

**Priya:** What does the app have to restrict?

**Tomas:** It has to restrict what end customers can send, what they can see, or both of those. End customers here are the subscribers who use the feature.

**Priya:** Marketing asked for a "custom instructions" box in the settings, switched off by default. Surely an opt-in box is harmless.

**Tomas:** It has to go. In a non-promptable offering we write every instruction that Claude receives. A custom instructions feature is ruled out even when it is only an option.

**Priya:** Power users also wanted to reword the assistant's system prompt and to tick which tools it may call.

**Tomas:** Both requests fall under the same guardrail. Subscribers can't change the system prompt, and they can't choose Claude's tools. Those decisions stay with our team.

**Priya:** Then I'll cut the three settings from the spec, and we can spend the next meeting on the input and output restrictions that the app will enforce.